Developers on the Claude API, Claude Platform on AWS, Claude Models on Google Cloud (Anthropic managed) or Amazon Bedrock can all define reusable, versioned agents and start sessions from them, although some details differ on Bedrock. Support is at the beta stage on every one of these four platforms. The product is Claude Managed Agents, and `managed-agents-2026-04-01` is the beta header that goes with it.